# Troubleshooting: Create Plugin fails or returns an error code

This entry covers `POST /v1/organizations/plugins` in the Claude Plugins API, available to Claude Enterprise organizations only (not Claude Console organizations or those with HIPAA readiness enabled). Error codes appear in `error.details.error_code`.

## The name is rejected

A Plugin's `name` is taken from the uploaded manifest, `.claude-plugin/plugin.json`, as are `display_name`, `description` and `manifest_version`. A valid name has at most 64 characters and uses only lowercase letters from any alphabet, digits, and hyphens. `Review_PR` and `review pr` both fail, because uppercase letters, spaces, underscores, and other punctuation are refused. Change the manifest to something like `review-pr`.

## 409 `plugin_name_taken`

Names must be unique within a marketplace, and this one is already in use there. When a Plugin holds the name, `details.plugin_id` gives that Plugin's ID, so you can see what you collided with.

## 409 `skill_name_taken`

This refusal applies to Plugins headed for the organization's library marketplace. One of the Plugin's skills shares its name with an organization skill that the Plugins API does not list, and `details.skill_name` tells you which name. Either rename the skill in your upload, or remove the organization skill in claude.ai.

## 503 `registration_pending`

Despite the status code, the upload was saved. The Plugin and its version are stored, with their IDs in `details`, but they cannot yet be used in claude.ai. Do not send the create request again: the stored Plugin now holds the name, so a retry returns `plugin_name_taken`. Create a version on the stored Plugin instead, and that step completes it.